**`output_format` in the Python Agent SDK**

`output_format` is the `ClaudeAgentOptions` field in the Claude Agent SDK for Python that sets the output format for structured responses. It is typed `dict[str, Any] | None` and defaults to `None`. An example value has the shape `{"type": "json_schema", "schema": {...}}`, where `"schema"` holds the JSON schema.

```python
from claude_agent_sdk import ClaudeAgentOptions

options = ClaudeAgentOptions(
    output_format={
        "type": "json_schema",
        "schema": {"type": "object", "properties": {"summary": {"type": "string"}}},
    }
)
```